**New team just spun up and I'm trying to tag their project with the team's name. The Claude Admin API says `tag_value_not_on_list`. What list?**

It's the list of values that belongs to the tag key. With project tags (beta, header `ce-project-tags-2026-10-09`), some tag keys take any value, and others take only the values on their list. The `400` error `tag_value_not_on_list` tells you that this key is the second kind, and that the value you sent isn't active on its list.

The fix depends on why it isn't active. If the team's name was never on the list, add it and then set the tag again. If the value is on the list but archived, ask an owner to restore it.